One printed line decides what happens after the judge plans a round: its first word is WAVE, CONCLUDE, RETRY or TAIL. The same command also adds the round's numbered claims to DIR/ledger.md in the run directory. If the line starts with `ERROR:` instead, the arguments were wrong and should be fixed, with the absolute DIR path first and four numbers after it; the rerun uses up no plan attempt. The command is ledger.py's `check`, used by the `/math-proof:siege` skill of the math-proof plugin for Claude Code, where SCRIPT stands for the ledger.py invocation:

```
SCRIPT check DIR {r} {CAP} {MIN_ROUNDS} {attempt}
```